**Q: How do I tell Claude that a function of mine exists so it can call it?**

Include a tool schema in your request. A tool schema is a description of the additional functionality you want to expose to Claude, and it travels in the same request as the user message. To let Claude use a tool, the request needs both parts: the user's message and the schema. For instance, a server might send the message "What's the weather in San Francisco?" together with a tool schema called `get_weather_schema`. With that schema in the request, Claude can respond by asking to use the `get_weather` tool, and your server then runs the function.